Marcus, a mobile developer, wants Claude's help in his terminal. His company pays for Claude through Google Cloud, and he assumes he must first sign out of his personal Anthropic account.

He doesn't. Claude Code, version 2.1.307 or later, can reach Claude through Claude Models on Google Cloud (Anthropic managed), with no need to log in to an Anthropic account or log out of one. It uses Application Default Credentials (ADC), the Google sign-in created for local development by:

```bash
gcloud auth application-default login
```

The account matters: it must be the one holding `roles/claude.user` on the project. If Marcus signed in with a different Google account, he runs the command again and picks the right one. Once his settings file points Claude Code at the service, its usage is billed through Google Cloud Marketplace like any other request there.